**Q: We have three organizations in our Claude for government tenant. Do I need to create a separate billing account for each? And could one organization draw from two accounts?**

No on both counts. Billing accounts in Claude for government are set up by Anthropic, so creating them isn't your job as tenant administrator. Several organizations may share a single billing account, which means all three of yours could be funded by the same one. The reverse doesn't work: every organization has to be linked to exactly one billing account, so it can't draw from two and it can't have none. When a shared account has a seat pool, you split it among its organizations on the **Seats** page.